# Troubleshooting: HTTP 403 when deleting an invite through the Claude API

**Symptom.** You try to remove a pending organization invite with the Claude API's Delete Invite endpoint, and the response has HTTP status 403 instead of 200. The request looked like this:

```bash
curl https://api.anthropic.com/v1/organizations/invites/$INVITE_ID \
    -X DELETE \
    -H 'anthropic-version: 2026-10-21' \
    -H "Authorization: Bearer $ANTHROPIC_API_KEY"
```

**Look at the response body first.** Delete Invite has one endpoint-specific error code, `sandbox_egress_restricted`, and it is returned with status 403. The code is found in the body as the value of `error.details.error_code`. If that nested field equals `sandbox_egress_restricted`, you have identified the error.

**If that code is absent.** Every Claude API method can also return the API's general HTTP errors, and Delete Invite is no exception. A failed call is therefore not always `sandbox_egress_restricted`, so read the body before drawing a conclusion from the status line.

**Compare your request with the expected shape.**

- The method is `DELETE`, set in curl with `-X DELETE`.
- The last path segment, `$INVITE_ID`, is the ID of the Invite to delete.
- The API key is sent in the `Authorization` header as a bearer token, in the form `Bearer $ANTHROPIC_API_KEY`. In the shell, that header needs double quotes so that the variable expands.
- The endpoint deletes invites that are pending.